**Why a story from Claude might be 200 words or 2,000**

Two hundred words or two thousand, a single character or a cast of five, comedy or drama: all of these outcomes satisfy the request "write a short story about a character who discovers a hidden talent." Nothing in that sentence tells Claude which to choose, so sending it is like rolling the dice. The cause of the unpredictability is a vague prompt, meaning one that states the task without any guidance.